Some customers of a travel-itinerary planner arrive through its website, while others first meet the product through its connector. The developer expects to design two unrelated account-creation systems and is budgeting time for both.

Sign in with Claude, a beta service on Claude Platform, supports both entry points. The sign-in code, which sends users to Claude and signs them in, can be added from an app or website, or from a connector. Letting people sign up from a connector builds on the same steps used for an app or website, so those steps are the ones to learn first.

Both routes can use one OAuth app in the Claude Console. If the website and connector have different redirect URIs, the second goes on the **Settings** tab. Keeping one production app matters, because each app receives a different `sub` identifier for the same person.